Oluwaseun, a DevOps consultant, is mapping out for a client how their automated pipeline is authorized to use the Claude API. He fetched the pipeline's identity record and expected it to explain the whole authorization setup.

He is looking in the wrong place. A service account in the Claude API, a named non-human identity in an organization, is a pure identity: a name plus an organization. Authorization lives on whatever references the service account, namely federation rules.

Get Service Account, `GET /v1/organizations/service_accounts/{service_account_id}`, tells him who the identity is by returning a `BetaServiceAccount` object. To understand how that identity is authorized, Oluwaseun should review the federation rules that reference it. Fetching the account itself requires an OAuth access token with the `org:admin` scope, from `ant auth login --scope org:admin` or a workload identity federation rule, and Admin API keys are not accepted.